**Zoom Meeting SDK for Web: any way to check the visitor's browser before init?**

Call `ZoomMtg.checkSystemRequirements()`, which checks browser compatibility, before you initialize the SDK. The Zoom Meeting SDK Web skill in the partner-built Zoom plugin (Anthropic's knowledge-work-plugins repository) shows an example that logs the result and then inspects two flags, `requirements.browserInfo.isChrome` and `requirements.browserInfo.isFirefox`. If neither is true, the example alerts the user that Chrome or Firefox gives the best experience.

```javascript
// Check browser compatibility before initializing
const requirements = ZoomMtg.checkSystemRequirements();
console.log('Browser info:', JSON.stringify(requirements));

if (!requirements.browserInfo.isChrome && !requirements.browserInfo.isFirefox) {
  alert('For best experience, use Chrome or Firefox');
}
```

The example only shows the alert; it contains no code that blocks other browsers.